The value of `budgetTokens` is bounded on both sides. This key of the Anthropic PHP SDK's `thinking:` array sets the thinking budget on Claude models older than 4.6, which take one. Its minimum is 1024, and it must be strictly less than the `maxTokens` of the same request, so a value equal to `maxTokens` is too large. Below, `$model` holds the ID of such an older model.

```php
$message = $client->messages->create(
    model: $model,
    maxTokens: 16000,
    thinking: ['type' => 'enabled', 'budgetTokens' => 10000],
    messages: [['role' => 'user', 'content' => 'Solve: 27 * 453']],
);
```